**Glossary: async tools on Claude message threads**

**Message thread.** A beta Messages API feature (header `message-threads-2026-08-12`) that keeps a conversation on the server briefly. A *create* request sends the whole conversation; a *continue* request sends only what is new.

**Late result.** The output of an async tool call, sent in a later request. On a thread its place is fixed: the first message of the continue request, ahead of any text in that message.

**Running result.** The other kind of async tool result, sent for a call that is still running.

**`thread_not_found`.** The error code of the 404 that a continue request can return when it sends a result.

**Replay.** A new create request containing the full conversation from your own copy. A result that was rejected with `thread_not_found` reaches Claude by being included in the replay. One replay may not be the last, because the new thread is also subject to expiry, and on some threads every request with a later result produces the error anew.

**Thread helper.** The SDK's helper for message threads, which performs replays. It makes no changes to async results when replaying: running results and late results go out exactly as your code first sent them.

**Threadless stretch.** An informal name for the requests sent without `thread` after an async call was running at a `compaction` block, on a thread that sends the `compact_20260112` edit in the one form that compaction at a token threshold allows there. The stretch ends at a later `compaction` block that has a summary and no call running at it. That block, by itself, is the starting point of the next thread.